To get Anthropic's set of advisor skills, such as `/pre-meeting` and `/compliance`, an advisor or firm runs two commands. The marketplace is added first, using the repository path with its `anthropics/` prefix. The install step follows and uses the shorter plugin name without that prefix.

```
claude plugin marketplace add anthropics/claude-for-financial-advisors
claude plugin install claude-for-financial-advisors
```

Together these commands install the Claude for Financial Advisors plugin.